Promptless is a plugin listed on the Claude marketplace at claude.com/marketplace/plugins/promptless. Its tagline reads "Search, read, and edit your documentation," which names the three basic things it lets Claude do with a set of documentation pages. The listing says that connecting Promptless to Claude is a way to keep documentation accurate and up to date, and that this work happens without leaving the conversation with Claude.